A maintainer who inherited a freshly ported codebase wanted a list of inherited bugs to fix, and searching the code turned up nothing. The run1-toml difference report in Anthropic's code-migration-kit-with-claude-code repository described this gap when it proposed the `BUG(port): <repro>` marker for defects copied on purpose from an original.

Two observations from its comparison of TypeScript ports of toml 0.10.2's `encoder.py` supported the proposal. The author of Translation B, the scratch baseline, had to guess the policy on bugs in the original and chose to fix them. Translation A, the rulebook-guided port, reproduced bugs such as turning `'a\x01b'` into `"ax01b"` and left no machine-findable record that they were bugs. A greppable marker, together with a written policy, was meant to address both problems.